Commercial counsel has a full review memo on a software subscription and now needs a short version for the budget owner. She wonders whether the contract has to be read through a second time. It doesn't. In the commercial-legal plugin of Anthropic's claude-for-legal repository, the work is split between skills. The vendor-agreement-review and saas-msa-review skills produce the full memo. The stakeholder-summary skill takes that memo as its input and tells Claude to read it and compress it.

The instruction is direct: "Don't re-review the contract — read the review." So counsel's order of work is a completed review from vendor-agreement-review or saas-msa-review first, followed by stakeholder-summary, which condenses the memo's findings into the short business note for the budget owner.